# Questions and Answers: Memos, Drafts and Trackers in Claude for Legal

Anthropic's Claude for Legal produces several kinds of written work across its plugins. Each one is a draft for attorney review and does not substitute for a lawyer.

**Which commands write memos?**
Three covered here do. `/legal-clinic:memo` writes an analysis memo on an IRAC (issue, rule, application, conclusion) scaffold and flags research gaps. `/legal-clinic:semester-handoff` writes case handoff memos at the end of the semester. `/employment-legal:investigation-memo` drafts or updates the privileged memo for an internal investigation.

**What surrounds the investigation memo?**
Four sibling commands in employment-legal share its internal-investigation skill. `investigation-open` opens the matter, `investigation-add` brings in documents and notes, `investigation-query` takes questions against the investigation log, and `investigation-summary` drafts a summary from the memo for a specific audience.

**What else helps a clinic student write?**
In legal-clinic, `/legal-clinic:ramp` handles semester onboarding with practice exercises. `/legal-clinic:research-start` maps out statutes, case law and search terms, and `/legal-clinic:draft` gives a first draft of a common clinic document. Where supervision is formal, the professor has a review queue at `/legal-clinic:supervisor-review-queue`.

**What does a corporate lawyer draft or track?**
In corporate-legal, `/corporate-legal:written-consent` drafts a board or committee consent in house format. `/corporate-legal:closing-checklist` shows the critical path and what is blocking close. `/corporate-legal:integration-management` tracks post-closing integration, including consents, and `/corporate-legal:entity-compliance` tracks entity compliance across jurisdictions.